Interest Groups (IGs) and Working Groups (WGs) are the two kinds of community group defined by SEP-1302, a Model Context Protocol (MCP) proposal created on 2025-08-05. An Interest Group facilitates discussions in order to define the problems that MCP should solve. A Working Group pushes specific solutions forward by collaboratively producing deliverables, which take the form of SEPs (proposals such as SEP-1302 itself) or community-owned implementations of the specification.